**Where Claude Opus 5 gains most in agentic coding**

Among coding jobs, Claude Opus 5 shows its greatest strength on the hard ones: multifile features, larger refactors, and end-to-end feature work. The model carries a task to completion and does not leave stubs or placeholders behind. Its best results come when it receives the complete task specification up front and is then left to run. Easier tasks, such as single-turn edits, also go well, although the gap between Claude Opus 5 and prior models is smaller there.